Kenji builds a homework-scheduling agent and is writing an internal reference on the tools his team uses. His table has a column for HIPAA status. He wonders whether the piece that lets the agent remember study habits between chats has its own status, and whether turning that piece off would change the answer for the rest.

The remembering comes from memory stores, a beta feature of Claude Managed Agents that persists information across sessions. Memory stores are not eligible for HIPAA. The status is not particular to memory: the ineligibility applies to all Managed Agents sub-features.

Removing the memory store from his sessions would therefore leave the answer unchanged. Kenji can write "not eligible" in the HIPAA column for memory stores and use the same entry for every other Managed Agents sub-feature in his table.